Executive assistants at a public health office want Claude to book and move meetings for them, while the research staff have no use for that and only read their calendars. At present Claude offers neither group a way to create an event.

With the Microsoft 365 connector, Claude Desktop offers a write action only when its permission is selected under **Access** on the **Microsoft 365** card of the Claude for Government Config page. Creating, updating, deleting and responding to events depends on `Calendars.ReadWrite`. To give groups different write permissions, the administrator sets the card at the group scope on the Config page, selecting `Calendars.ReadWrite` for the assistants' group and leaving it unselected for the researchers. The permission must also be added and approved on the Microsoft Entra app registration.